Two questions decide how an eval should exercise a Claude app: can the real flow run safely, and can it run reproducibly? If both answers are yes, the eval sends its cases through the true entry point and measures real outcomes, with the tools left in place. Only a "no" to one of them justifies replacing tools with stand-ins, the fallback known as tool stubbing.